**The `dashboard:read:<resource>` scope pattern**

`dashboard:read:<resource>` is the form taken by every scope for the Zoom Account Dashboards endpoints in the granular OAuth scopes reference of the Zoom plugin, a partner-built plugin in Anthropic's knowledge-work-plugins repository. Each endpoint appears twice, once with the `:admin` suffix and once with `:master`. List meetings shows the pattern:

```
dashboard:read:list_meetings:admin
dashboard:read:list_meetings:master
```

The reference lists no dashboard scope for write, update or delete actions, and it lists none without a suffix.